**Secrets that older Claude Code versions passed to subprocesses**

On Claude Code versions earlier than v2.1.251, a Bash command or hook could still read `DB_PASSWORD`, `NPM_TOKEN`, and `CLAUDE_CONFIG_DIR` with credential removal turned on. Passwords inside `DATABASE_URL`, `NPM_CONFIG_REGISTRY`, and `PIP_INDEX_URL` also came through as they were. `AWS_SECRET_ACCESS_KEY` and `ANTHROPIC_API_KEY`, by contrast, were already taken out. That narrower behavior belonged to the earlier form of the subprocess environment scrub, which `CLAUDE_CODE_SUBPROCESS_ENV_SCRUB` controls.